After retiring an old ticketing system, a telecom operations engineer wants its credential out of a Claude Tag Bundle. The cleanup script's delete call to the Claude Tag API comes back `403`, code `claude_tag_credentials_not_enabled`:

```text
Bundle Credentials are not enabled for this organization; an organization owner can delete the credential in claude.ai
```

This code is returned when someone tries to delete a credential and the organization can't use the credential endpoints. The credential can still be removed by another route: the engineer asks an organization owner to delete it in claude.ai. A cleanup script can catch the code and flag the credential for an owner to handle.

This applies to the beta Claude Tag API (header `anthropic-beta: experimental-claude-tag-2026-10-21`), which only Claude Enterprise organizations can use.